A search for the word "thinking" across a laundromat chain's FAQ bot turns up nothing, and the developer marks reasoning changes as "not applicable" in the plan to leave Claude Haiku 4.5. That conclusion is wrong for Claude Sonnet 5.6, where thinking is always on, even in requests that don't ask for it. This is the biggest change from Claude Haiku 4.5, Claude Sonnet 4.6, Claude Sonnet 4.5 and Claude Sonnet 4 alike.

Effort is the only request parameter that controls how much Claude Sonnet 5.6 thinks, and `"low"` minimizes it. This Python SDK call to the Messages API sets effort and prints only text blocks:

```python
client = anthropic.Anthropic()

response = client.messages.create(
    model="claude-sonnet-5-6",
    max_tokens=4096,
    messages=[{"role": "user", "content": "How long does a dryer cycle take?"}],
    output_config={"effort": "low"},
)

for block in response.content:
    if block.type == "text":
        print(block.text)
```

Turning thinking off returns a 400 error.